A hillclimb, meaning round-by-round tuning of a Claude API prompt or configuration against an eval's score, inherits every flaw in that eval. If the eval is broken, climbing on it multiplies the misdirection. What gets "improved" is an artifact of the eval, and the team ends up with nothing real to ship. The eval therefore needs to be checked for soundness before round 1.